**Design note: variable expansion in Claude Code MCP policy entries**

Before Claude Code compares an MCP server with a `serverCommand` or `serverUrl` entry in `allowedMcpServers` or `deniedMcpServers`, it expands `${VAR}` and `${VAR:-default}` references on both sides. The entry `["${HOME}/bin/server"]` thus matches a `.mcp.json` server whether that server is written with the same reference or with the expanded path. On Windows the reference has to name a variable that is set there, for example `${USERPROFILE}` in place of `${HOME}`.

The two sides don't read the same environment. A server's configured value expands from the live process environment, like the rest of `.mcp.json`. A policy entry expands from a pinned environment, which means a variable set in a project or user settings file can't alter the meaning of an allowlist entry.

The lists also differ from each other:

- **`allowedMcpServers`** reads the environment Claude Code started with, plus `env` values from managed settings. If expansion would change a URL entry's scheme, host, or path scope, Claude Code ignores that entry.
- **`deniedMcpServers`** reads the same two sources and has one more fallback. A variable that has neither a startup value nor a `:-default` is filled from settings files outside the repository, such as user or managed settings, and this only ever widens what the entry matches. A URL entry whose scheme, host, or path scope changes through expansion still matches.

The pinned environment and these per-list rules require Claude Code v2.1.219 or later.

Pinning leaves one dependency in place: a policy entry that references a variable still takes the value held by the shell that launched Claude Code. Entries relied on for enforcement should use literal URLs and literal commands.